**"View invitation": opening a Claude artifact you were invited to**

"View invitation" appears in the email Claude sends when someone invites you to an artifact, a beta feature for inviters on Pro, Max, Ultra, Team, and Enterprise plans. The email shows the inviter's email address and the access you'll have. Click it and sign in to your existing Claude account in a web browser, even if that account uses a different address. Then click "Accept and open," or "Accept with this account" if you're signed in with a different address. If "This invitation isn't available" appears, sign in with the address the invitation was sent to.